**`transform_schema()` returns a stale schema**

*I modify a model class at runtime and call `transform_schema()` on it again. I thought it rebuilt the JSON schema every time, but now I keep getting the first one.*

The behavior changed in version 2.16.0 (2026-12-01) of the Anthropic Python SDK. As a structured outputs performance improvement, `transform_schema()` began generating a model's JSON schema only once. A model whose schema changes after it is first passed keeps its first schema, as it already did with `parse()` and `stream()`. To generate the schema on every call, pass `Model.model_json_schema()` instead of the model itself:

```python
transform_schema(Model)                      # keeps the first schema
transform_schema(Model.model_json_schema())  # generates it on every call
```